A travel planner written with the Python SDK looks up forecasts through a `get_weather` tool. Its Claude Sonnet 5 request passed `tool_choice={"type": "tool", "name": "get_weather"}` to guarantee the call, and Claude Sonnet 5.6 answers that forced choice with a 400 error. The rewrite lets the model choose, names the tool in the prompt and turns on strict tool use. Here, `tools` is the planner's existing list of tool definitions:

```python
client.messages.create(
    model="claude-sonnet-5-6",
    max_tokens=1024,
    tools=[{**tool, "strict": True} for tool in tools],
    tool_choice={"type": "auto"},
    messages=[
        {
            "role": "user",
            "content": "What's the weather in Paris? Use the get_weather tool.",
        }
    ],
)
```

Each strict tool's schema also needs `additionalProperties: false` on every object. The production request should set an effort level through `output_config` and leave room in `max_tokens` for thinking. Without those, the Claude Sonnet 5.6 response can stop before the tool call.